Bringing AI to life sciences organizations means fitting it to regulated science, and Anthropic says it has a method designed for those realities. According to the company, it arrived at this method by working alongside its customers, and it calls the result "a proven approach." Anthropic makes this statement in a 35-minute read on claude.com called "The Enterprise AI Transformation Guide for Life Sciences."